**Commands of the Claude memory tool**

The Claude API memory tool (`memory_20250818`, client-side, described as beta in a Claude Cookbook tutorial of May 22, 2025) has six commands, which the application executes:

- `view` shows directory or file contents and takes `path`.
- `create` creates or overwrites a file and takes `path` and `file_text`.
- `str_replace` replaces text in a file and takes `path`, `old_str` and `new_str`.
- `insert` inserts text at a line number and takes `path`, `insert_line` and `insert_text`.
- `delete` deletes a file or directory and takes `path`.
- `rename` renames or moves a file and takes `old_path` and `new_path`.

```json
{"command": "create", "path": "/memories/notes.md", "file_text": "..."}
```